The "Check whether this design system can move to Claude" card in standalone Claude Design (claude.ai/design) is the tool for fixing a design system that can't move. Open the design system in the standalone version and click "Check" on the card. Fix the files it lists, then click "Check again" until it says "Nothing found in the way." Finally, move the design system the same way as a project.